Connectors (Google Drive, Gmail, Google Calendar, and custom connectors), the built-in GitHub integration, desktop extensions, and Claude in Chrome link Claude to other tools. In a Claude Enterprise organization with the HIPAA configuration, which brings local Claude Code and Cowork sessions under Anthropic's Business Associate Agreement (BAA), all are off by default, and the BAA covers none of them even after an Owner enables them. An Owner turns on each connector and the GitHub integration in **Organization settings > Connectors**, adds each desktop extension to the **Desktop extension allowlist** there, and enables Claude in Chrome in **Organization settings > Claude in Chrome**.